`ccr_channel_manager_added` is recorded in the Claude Compliance API feed when an org owner or admin assigns an organization member to manage the Claude-in-Slack configuration of one Slack channel. Its counterpart, `ccr_channel_manager_removed`, is recorded when an owner or admin removes that assignment. The GET `/v1/compliance/activities` endpoint also returns `ccr_slack_channel_joined`, which means that Claude's Slack app joined a public Slack channel at the request of an organization administrator.